**`CLAUDE_CODE_SKIP_PROMPT_HISTORY` and `--no-session-persistence`**

Both of these stop Claude Code from writing transcripts, the local JSONL files that save a session's conversation, but their reach differs. `CLAUDE_CODE_SKIP_PROMPT_HISTORY` is an environment variable that suppresses transcript writes in interactive sessions, `-p` sessions, and Agent SDK sessions. `--no-session-persistence` is a CLI flag used together with `claude -p`, and it affects only that single non-interactive run:

```bash
claude -p --no-session-persistence "list the failing tests"
```